With programmatic tool calling on Claude Platform, the work is split between Claude and Anthropic's code execution sandbox. Claude writes a single code block that covers a whole sequence of tool calls, and the sandbox runs it. The result is fewer `tool_result` roundtrips, the exchanges in which a tool's output is sent back to Claude. The approach suits chains of tool calls that are able to run as a single script.